A comment on a pull request deletes nothing, yet teammates see it. That visibility is enough for Anthropic's sample prompt on autonomy and safety for Claude Opus 4.6 to ask for the user's confirmation first. An ordinary code push, a comment on an issue, a sent message and a change to shared infrastructure get the same treatment. The prompt groups them under their own heading, operations visible to others, kept apart from its lists of destructive and hard-to-reverse operations.